**Writing onboarding notes for teammates: what are the exact steps to grab a test token for Claude's MCP connector?**

The MCP inspector walks through OAuth and yields an access token for testing. It needs Node.js installed.

```bash
npx @modelcontextprotocol/inspector
```

1. In the left sidebar, set **Transport type** to **SSE** or **Streamable HTTP**.
2. Enter the MCP server's URL.
3. On the right, after **Need to configure authentication?**, click **Open Auth Settings**.
4. Click **Quick OAuth Flow** and authorize on the OAuth screen.
5. Work through **OAuth Flow Progress**, clicking **Continue** until **Authentication complete** appears.
6. Copy the `access_token` value.

Paste that value into `authorization_token` in the server's `mcp_servers` entry of your Messages API request. The field names differ: the inspector shows `access_token`, and the MCP connector (beta) takes `authorization_token`.